**Reviewing a PR that turns on adaptive thinking in our existing Claude API tool loop. The author treats thinking blocks as display-only and drops them. Approve?**

Hold the approval. Thinking blocks, the blocks that carry Claude's reasoning, aren't only for display once tools are involved. Passing them back correctly is part of combining adaptive thinking with tool calls, so the PR's handling of those blocks belongs in the review.

Point the author to "Use thinking with tools" in Anthropic's cookbook. It treats the two topics together: combining adaptive thinking with one or several tool calls, and passing thinking blocks back correctly. Ask them to check the loop against that entry before merging.